A recruitment manager keeps hearing the same question from sites: how old can a candidate's qualifying tests be when the candidate enrolls? The draft protocol is silent on it.

Section 8.1, Efficacy Assessments, of the FDA clinical protocol template in the anthropics/healthcare clinical-trial-protocol skill asks the protocol to answer this. It should state the time frame prior to enrollment within which screening procedures and evaluations must be performed. The template's example is "within 28 days prior to enrollment," which illustrates the form and is not a fixed rule.

Section 8.1 also asks for the sequence of events during screening and any decision points about participant eligibility. If a separate screening protocol is developed, the protocol describes how it will be used to identify participants for the study. Finally, it discusses any special conditions that must be achieved during enrollment and/or the initial administration of the study intervention.